Meeting transcripts go in and action lists come out; that is all a co-working space asks of its Claude agent. The Rust developer disabled web search and assumed that covered the web. Claude Managed Agents (beta) has two web tools in its agent toolset, web fetch and web search, and each gets its own config. An agent that has no use for the web should have both disabled:

```rust
use anthropic::types::beta::agents::{
    BetaManagedAgentsAgentToolset20260401Params,
    BetaManagedAgentsWebFetchToolConfigParams, BetaManagedAgentsWebSearchToolConfigParams,
};

let toolset = BetaManagedAgentsAgentToolset20260401Params::new()
    .add_config(BetaManagedAgentsWebFetchToolConfigParams::new().enabled(false))
    .add_config(BetaManagedAgentsWebSearchToolConfigParams::new().enabled(false));
```

The missing piece was the web fetch line. The toolset then goes onto the agent's params through `.add_tool(toolset)`. The two tools should be turned on only when a job needs the web, and summarizing supplied transcripts does not.